**`get_quote(**func_params)` and matching parameter names**

`get_quote(**func_params)` is how Anthropic's Python support chatbot calls its quoting function. `func_params` holds `tool_use.input`, the arguments that Claude put in its `tool_use` block (the part of a response that requests a tool). Unpacking works because the function's parameters carry the same names as the properties of the tool's `input_schema`. The function is only a stub: it waits one second and returns 100 USD per month. A real version can call an HTTP endpoint or a database.

```python
import time


def get_quote(make, model, year, mileage, driver_age):
    """Returns the premium per month in USD"""
    time.sleep(1)
    return 100
```